**Q: My MCP client downloaded the auth server's metadata JSON. Anything to verify before using the endpoints in it?**

A: Yes. A Model Context Protocol (MCP) client doing OAuth authorization over HTTP must check two values:

```json
{
  "issuer": "https://auth.your-server.com",
  "code_challenge_methods_supported": ["S256"]
}
```

`issuer` must be identical to the issuer identifier that the client used to build the metadata URL. If it isn't, the client must not use the document.

`code_challenge_methods_supported` must be present. Its absence means the authorization server doesn't support PKCE, the mechanism in which the client sends a `code_challenge` in the authorization request and a verifier in the token request. In that case the client must refuse to proceed.